**Worked example: a shop owner checks a task list against the Hermoso plugin**

Suppose the owner of a small candle shop has no website yet and wants to know which launch tasks could be done from Claude with Hermoso, a plugin in the Claude plugin marketplace. The owner compares each task with what the Hermoso listing claims.

*Task 1: get a site online.* The listing says that a user can put their own website live with their domain, email forwarding and payments. For the shop, that would mean the site, the domain that it runs on, forwarded email and payments.

*Task 2: make the site discoverable.* According to the listing, the plugin helps get that website found in two places, search engines and AI answers.

*Task 3: announce the opening.* Publishing and scheduling one's own posts is a listed capability, so the owner could prepare announcements and set them to go out later. Running creator campaigns is listed as well.

*Task 4: study other ads before buying any.* The listing claims that a user can research ads already working in any market, which would include the market for candles.

*Task 5: advertise and review the results.* Hermoso's listing covers building and managing the user's own campaigns on Meta, Google Ads and TikTok, along with reporting on the user's own ad accounts and website analytics.

All five tasks match something that the listing says can be done from Claude.